**Seven checks before a demand letter is drafted**

No demand letter text should be written until the user has actually engaged with seven questions, covering privilege filters, admission risk, accord-and-satisfaction, settlement-communication posture, a privilege waiver scan, tone posture and factual accuracy. If the user declines to engage, drafting stops, on the view that a checklist acknowledged blankly is worse than having none. This sequence is called the pre-draft gate, and it is an instruction to Claude in the `demand-draft` skill of Anthropic's litigation-legal plugin, published in the claude-for-legal repository.